Zoom's Reports API comes with a warning in the Zoom plugin's guide "Retrieve Meeting Details and Subscribe to Events": it does not deliver real-time events. According to the guide, it provides only historical data after a meeting ends, has no WebSocket or webhook integration, and is not suitable for real-time monitoring. The uses the guide gives for it are auditing, analytics and compliance.